Removal of a no-PHI record is handled by Anthropic support alone. The record is Anthropic's copy of a customer's confirmation, made in the Verification Portal for the Enterprise Frontier Safeguards (EFS) beta, that a Claude Platform organization doesn't process protected health information (PHI). Taking it off carries two risks: the organization's EFS access can end, and its API requests can start to fail.